**Token count and stop reason for a streamed Claude call (PHP SDK)**

*Q:* For a dashboard I need two values per streamed request in the Anthropic PHP SDK: how many tokens Claude wrote and why it stopped. Must I dig them out of individual events?

*A:* No. Both are part of the message that `MessageAccumulator` assembles from the stream's events. The output token count is at `$message->usage->outputTokens`, and the same message object carries the stop reason. With `$stream` from `$client->messages->createStream` (named parameters need SDK v0.5.0+):

```php
use Anthropic\Lib\Streaming\MessageAccumulator;

$accumulator = MessageAccumulator::forMessages();
foreach ($stream as $event) {
    $accumulator->accumulate($event);
}
if (!$accumulator->isComplete()) {
    throw new RuntimeException('The stream ended early');
}
$message = $accumulator->message();
echo $message->usage->outputTokens, "\n";
```